The `morning-plant-pulse` skill in Anthropic's Claude for Manufacturing plugin lists reason codes that are heavily "Other" among its edge cases. It treats this as a coverage problem in the plant's data and has Claude report it as a finding of its own in the morning report. The skill says the problem is not something to smooth over.